**Q: We left "User prompts" unchecked in Cowork monitoring but selected "Full model API traffic". So our collector won't see prompts, right?**

It can see them. **Full model API traffic** is a **Content capture** checkbox for Cowork's OpenTelemetry export (Team and Enterprise plans) that adds the request and response bodies of calls to the model. Those bodies include prompts, responses, tool inputs, and tool results, regardless of which other checkboxes you select. Its matching category in the `otlpContentCapture` device key is `rawApiBodies`.

Coverage depends on where the session runs. Cowork sessions on the user's computer carry this content. Some Cowork sessions in the cloud do too, so don't count on it being either present or absent there. Chats don't carry it.